**Q: Our Managed Agents all share one OpenShell `policy.yaml` and it's been fine. I assume that keeps working when we add a different type of agent?**

According to the README of the `openshell-policy` quickstart in anthropics/claude-quickstarts, it does not: a single shared `policy.yaml` stops being enough once a second kind of agent exists. The README names three gaps. Someone has to decide what each kind of agent may reach. Something has to hold every sandbox to that decision, including "the ones that were edited by hand at 2 a.m." And operators need a way to find out what a new agent needs that is not "open everything and read the logs". The quickstart answers those gaps with a signed per-agent ceiling on network access, a proof against it, and a record.